A tabletop role-playing campaign tracker on Claude Opus 5.5 deletes old dice-roll tool results in its own code and splices in a hand-built recap so sessions stay manageable. Since Claude Opus 5.5 has preserved thinking, every such rewrite invalidates the thinking blocks that follow it.

Moving the shrinking to the server solves the conflict. The Claude Platform's server-side compaction and context management supply the shapes that the preserved-thinking check honours. The check compares the conversation as the app sent it, so the API's own threshold compaction and context editing never count as edits. For the recap that the game master triggers at a chosen moment, the honoured shapes include on-demand compaction, which is a beta: `compact-2026-09-04`. The tracker keeps resending its transcript unchanged and retires the client-side deletion and recap code.